**`test-runs.json` in `modernize-verify`**

`analysis/$system/equivalence/test-runs.json` is written once by Claude in step 5 of the Code Modernization plugin's `modernize-verify` command, with paths and words only. It holds `date`, `legacy` (`ran`, `how`, `why`), `leftOut`, `suites` and `canaries` (test runs against a deliberately broken line). A canary entry looks like this:

```json
{ "module": "<module>", "change": "<what you broke>",
  "junit": ["analysis/$system/equivalence/canary/<module>"], "log": [] }
```

Every suite and canary needs `junit` or `log`, because a file the proof pack script cannot parse is no evidence. `module` is the folder name under `modernized/$system/`, though an uplift's entries may name a unit. A `note` puts the cause first, in under 250 characters.